**What string do I filter on for attestation changes in the Compliance API? I guessed "security_posture" and wasn't sure.**

The type name is `org_security_control_attestation_updated`. Security posture activities, which record a person making or changing an attestation about a security control, carry that value in their `type` field in the Compliance API Activity Feed. Pass it in the `activity_types[]` query parameter, brackets included, and the response is limited to those activities:

```bash
curl --fail-with-body -sS -G \
  "https://api.anthropic.com/v1/compliance/activities" \
  -H "x-api-key: $ANTHROPIC_COMPLIANCE_ACCESS_KEY" \
  -H "anthropic-version: 2026-10-21" \
  --data-urlencode "activity_types[]=org_security_control_attestation_updated"
```

The key is a Compliance Access Key that covers the organization and has the `read:compliance_activities` or `read:org_audit` scope.